**How deep should my directory prep go on Linux?**

For a self-hosted Claude Managed Agents worker with a "User Preferences" memory store, do I create `/mnt/memory`, `/mnt/memory/user-preferences`, or both?

**Answer:** Create the parent only, and do it before you start the worker. This command also makes it writable by `$USER`, and the owner should be the user that the worker runs as:

```bash
sudo mkdir -p /mnt/memory && sudo chown "$USER" /mnt/memory
```

Leave `/mnt/memory/user-preferences` alone. The worker creates each store's directory itself, and it fails the work item if anything already exists at that path, even an empty directory. Skip the command on macOS, where the root volume is read-only and `/mnt` has to be created as a link through `/etc/synthetic.conf`. Memory stores in self-hosted sandboxes are in beta on the Claude API.